# How to handle a ramp limit 429 on the Claude Messages API

A sharp jump in traffic to the Claude API can produce a 429 `rate_limit_error` while your organization is still under its rate limits. This happens because of ramp limits, which cap how quickly usage of a model can grow and which are separate from rate limits. The steps below cover identifying this error and recovering from it.

## Step 1: Check the error code

On the Messages API, read the field `error.details.error_code`. A 429 caused by a ramp limit has the value `ramp_limit_exceeded` there. This fragment shows only that field, not a full error response:

```json
{
  "error": {
    "details": {
      "error_code": "ramp_limit_exceeded"
    }
  }
}
```

## Step 2: Wait

Anthropic's advice begins with a pause. The value in `retry-after` is a number of seconds, and you should wait that long before trying again.

## Step 3: Hold traffic steady

Once the wait is over, keep your traffic at the level where requests succeed. Anthropic recommends holding steady at that level before any increase.

## Step 4: Raise traffic gradually

From the steady level, increase traffic gradually. A sharp jump is the condition that can trigger the error in the first place, even with room left under your rate limits, so the final step is a gradual climb toward the volume you need.